A sneaker reseller wants a video of a presenter holding one of his shoes, and he wants to check how she holds it before he pays for the clip. The QuickDesign skill in anthropics/claude-plugins-community describes a path for UGC in which an avatar holds, wears or interacts with a product, called the "banana edit pre-stage". The avatar and product are first composed into a single image with a Nano Banana edit. That image is then fed to Seedance R2V, the reference-to-video model, as one `@Image1`.

The extra step costs about 12-48 credits. In exchange, both the agent and the user see the composition before paying for the 12s video, and the skill says drift in the middle of the render is lower. The reseller can judge the grip on the still image.